A test of sign-up from your connector (the **Continue with Claude** dialog box, part of the signing in with Claude beta) has three prerequisites. You need a Claude account that can add connectors, preferably on a Free, Pro, Max, or Ultra plan. Your product must have no account with that Claude account's email address, so the test creates a new one. The browser must not be logged in to your product. On Team or Enterprise plans, the test might be blocked or add the connector organization-wide.